**`organization_id` errors on List Connector Requests**

The `organization_id` query parameter selects which organization List Connector Requests (`GET /v1/organizations/connector_requests`) reads in the Claude API's Connectors API, a beta for Claude Enterprise organizations only. A value that is neither a UUID nor an `org_`-prefixed ID returns a 400. Three cases return a 404: an organization that is not a child of the key's parent organization, an organization where the Connectors API is not available, and another organization passed by a key that may read only its own.